**Which platforms can the Zoom plugin for Claude help me build a custom video app on? I'm hoping it isn't web-only.**

It isn't limited to the web. The Zoom plugin, kept in `partner-built/zoom-plugin` of the anthropics/knowledge-work-plugins repository, includes a reference skill named `build-zoom-video-sdk-app`. That skill covers Zoom Video SDK, the Zoom product for fully custom video sessions rather than actual Zoom meetings. It has platform guides for nine targets: Web, React Native, Flutter, Android, iOS, macOS, Unity, Linux and Windows. Each target has its own `SKILL.md` in a platform folder, such as `web/SKILL.md`, `ios/SKILL.md` or `unity/SKILL.md`.